Long responses generated at fast speed use up an output token allowance measured per minute, and Claude Platform shows it in two places. The Rate limits page of the Claude Console, at platform.claude.com/spending/rate-limits, displays the fast mode rate limits. Current status comes back in Claude API response headers: the ceiling per minute in `anthropic-fast-output-tokens-limit`, the unused amount in `anthropic-fast-output-tokens-remaining`, and the reset time in `anthropic-fast-output-tokens-reset`. These apply to fast mode, requested in the Messages API with `speed: "fast"` on supported models such as Claude Mythos 5.2.